**Where optional dependencies go in anthropic-sdk-python**

Dependencies in the Anthropic Python SDK are split by audience. Anything meant only for development belongs in `[dependency-groups]`, while optional packages that users install are extras listed under `[project.optional-dependencies]`. So that a user who lacks one gets a helpful message, SDK code that depends on an absent extra points to `pip install anthropic[<extra>]`. The error carrying that message is `MissingDependencyError`.